Yusuf gave Claude Design his coffee brand's color palette and nothing else. The design system that came back, the reusable colors, typography, components, and layout patterns Claude applies to new designs, has the right shades but none of the brand's relaxed character.

The input was too thin. For best results, a design system should be built from real examples along with specs. A finished landing page or marketing site tells Claude more about how a brand feels than a color palette does alone. Yusuf could add screenshots of his shop's website or a well-designed deck.

Iterating is the other part of the fix. When the first extraction doesn't capture the brand well, he can try uploading additional or different assets. In standalone Claude Design at claude.ai/design, uploads after onboarding happen from organization settings.